Claude Opus 4.8 improved on Claude Opus 4.7 in prompt caching and in adaptive thinking when it launched on May 28, 2026. For prompt caching, the minimum cacheable prompt length was 1,024 tokens, which was lower than the minimum on Claude Opus 4.7. For adaptive thinking, once it was enabled, Claude Opus 4.8 triggered reasoning only when a turn needed it. That cut wasted thinking tokens relative to Claude Opus 4.7 running at the same effort level.